An appointment-booking tool for dental clinics has a blunt workaround: whenever a Claude call fails authentication, it emails the clinic and asks its administrator to go through the approval screen again. Clinics are tired of the emails.

The tool uses linked billing (beta, part of Claude Platform OAuth), where a clinic's Claude organization is tied to a user profile in the app and pays for its requests. A 401 `authentication_error` on a request with the clinic's access token first calls for the newest access token or a refresh of the OAuth tokens. Linking the customer again is right in only three cases:

- The clinic's user profile shows as **Unlinked**.
- The app holds no refresh token for the clinic.
- The refresh returns `invalid_grant`.

The developer should send the email only when one of those three conditions is true.